**Q: Both `make deploy-infra` passes finished on my fork of the re:Invent coding agent demo. What permissions are still left for me to add by hand?**

Four permission steps follow the second `make deploy-infra` pass in the checklist for new forks in LEARNINGS.md of Anthropic's archived repository anthropics/riv2025-long-horizon-coding-agent-demo. They apply to the AgentCore execution role, the IAM role created manually between the two passes. The deployer adds an inline policy for ECR (container registry) permissions, another for Bedrock inference profile permissions, and a third for CloudWatch Logs permissions. The last step is conditional: SSM permissions are added only if they are not already present.